**Q: Pasted screenshots used to be in `~/.claude/image-cache`. Now my old ones are gone and new ones never appear there. What changed in Claude Code?**

The location moved. Claude Code v2.1.274 and earlier saved attached images in `~/.claude/image-cache/<session>/`. Later versions put pasted and attached images in a per-session `images/` directory under the temp directory, which the `CLAUDE_CODE_TMPDIR` environment variable controls. Look there for recent screenshots.

The old ones likely vanished because of how cleanup treats that folder. Most session data is kept until it passes the `cleanupPeriodDays` age cutoff, but the cleanup sweep removes other sessions' leftover directories in `image-cache/` without waiting for that cutoff.